Samir's software company connects Claude to its own internal tools and also lists its product in the public directory of servers. His hand-kept spreadsheet mixes the two kinds of change together.

The Claude Compliance API separates them. For MCP (Model Context Protocol) servers inside the organization, the activity feed uses `mcp_server_created` (added), `mcp_server_updated` (configuration changed) and `mcp_server_deleted` (removed). `mcp_tool_policy_updated` records that an MCP tool's permission restriction was set or cleared.

The organization's own MCP directory listing has a different family: `mcp_directory_server_created` for a draft listing, `mcp_directory_server_updated` for changes, `mcp_directory_server_published` when the approved listing is published, and `mcp_directory_server_deleted`.

To follow only the listing, Samir calls:

```http
GET /v1/compliance/activities?activity_types[]=mcp_directory_server_created&activity_types[]=mcp_directory_server_updated&activity_types[]=mcp_directory_server_published&activity_types[]=mcp_directory_server_deleted
```